**The `VideoQuality` enum**

`VideoQuality` is an enum imported from `@zoom/videosdk`, the npm package of the Zoom Video SDK for Web. It has five values, numbered 0 to 4, running from 90p to 1080p. The Video SDK Web reference in the partner-built Zoom plugin (anthropics/knowledge-work-plugins) recommends `Video_360P` for most cases.

```javascript
import { VideoQuality } from '@zoom/videosdk';

VideoQuality.Video_90P   // 0
VideoQuality.Video_180P  // 1
VideoQuality.Video_360P  // 2 (recommended for most cases)
VideoQuality.Video_720P  // 3
VideoQuality.Video_1080P // 4
```